**Is there code of yours between the claim and the worker?**

One question settles responsibility for the per-session secret in self-hosted Claude Managed Agents (beta): does your own code receive the claimed work item before a worker runs it? If so, you must hand the secret on, and to that session's sandbox alone. This applies to `ant beta:worker poll --on-work` and to the Python, TypeScript, and Go SDK pollers. If a single process does both the claiming and the running, it carries the secret across without help. That describes `EnvironmentWorker` with `run()` (`Run()` in Go) and `ant beta:worker poll` used without `--on-work`.